**`remote.defaultEnvironmentId`**

`remote.defaultEnvironmentId` is the Claude Code settings key that holds the default cloud environment for sessions created from the CLI. The `/remote-env` command writes your pick to this key in your user settings, so it applies in every project on your machine until you change it. A value for the same key at a higher-precedence settings layer, such as a repo's project settings, takes priority. IDs of self-hosted environments, which have the form `ccpool_...`, follow a stricter rule about which layers Claude Code honors them from.